Priya maintains the observability stack at a fintech startup, and her collector listens for gRPC. A few engineers copied an old snippet that sets `OTEL_EXPORTER_OTLP_LOGS_PROTOCOL=http/json`, and she has been messaging them one at a time to delete it.

Claude Code's managed settings can handle the cleanup. On v2.1.217 or later, when `OTEL_EXPORTER_OTLP_PROTOCOL` is set in managed settings, Claude Code removes every developer-set per-signal protocol variable at startup. A per-signal variable applies to one type of OpenTelemetry data; `OTEL_EXPORTER_OTLP_METRICS_PROTOCOL` and `OTEL_EXPORTER_OTLP_LOGS_PROTOCOL` are examples. Priya adds this to the managed file:

```json
{
  "env": {
    "OTEL_EXPORTER_OTLP_PROTOCOL": "grpc"
  }
}
```

The removal is noted as a warning in the debug log. This behavior doesn't describe sessions that export to the Enterprise Admin Console's collector.